**Where generated brand voice guidelines are kept between sessions**

So that brand voice guidelines outlast the conversation that produced them, they are written to a file. The default file is `.claude/brand-voice-guidelines.md`, located inside the user's working folder. This save is the eighth step, "Save for Future Sessions", in the workflow of the guideline-generation skill, which belongs to the Brand Voice plugin by Tribe AI. The plugin's files are in Anthropic's knowledge-work-plugins repository on GitHub.